A QA tester exporting every open Sentry issue gets back only the first batch and is tempted to guess the value that would fetch the next one. The Sentry API reference in the sentry-api skill of Anthropic's claude-tag-plugins repository says not to hand-construct cursors. Sentry uses cursor pagination, and every list endpoint returns a `Link` response header. The way forward is to read that header, find the URL marked `rel="next"`, and request it verbatim, without rebuilding or editing it. So after calling `GET /api/0/organizations/{org}/issues/`, she takes the next URL from the `Link` header of each response. The same approach applies to other lists, such as projects and releases. The skill's `SKILL.md` file covers the mechanics under Pagination.